**Q: So growth-pulse, in Anthropic's Small Business plugin, is basically a dashboard that collects my marketing numbers in one place?**

No. The skill states its aim this way: "The story is the deliverable here — not the dashboards." Its reasoning is that owners describe pulling numbers from three dashboards and then trying to find the story on their own, and growth-pulse is meant to do that interpretive work for them. What Claude is asked to produce is one page that answers whether the business's growth engine is working and what to do about it this week. The numbers are there, but they serve as evidence for that answer.